While reading material about a Model Context Protocol (MCP) server, Tomasz, a backend engineer, keeps seeing the string `io.modelcontextprotocol/ui` and wonders who defines it and where the authoritative rules are written down.

That string is the namespace of MCP Apps, the official MCP extension for interactive user interfaces. Its specification sits in the `specification` folder of the `modelcontextprotocol/ext-apps` repository on GitHub:

```
https://github.com/modelcontextprotocol/ext-apps/tree/main/specification
```

The MCP Apps Working Group is responsible for that specification and for the related SEPs, the proposals through which MCP changes are put forward. When Tomasz needs to check what the extension requires of an app or a host, that folder is the place to read, and questions about work under the `io.modelcontextprotocol/ui` namespace fall to that group.